**What is behind a connector in Claude?**

When a person in Claude uses a connector to reach some outside product or data, the thing doing the work is a server that the product's developer built. Its job is to open that product or data to Claude. The developer's term for it is an MCP server, named after the Model Context Protocol. "Connector" is the label Claude's users see for that server.